**Test plan for a parser of Claude code execution results (Claude API, Python SDK)**

This plan covers a function that turns successful code execution tool results into log lines. Each result has an outer block, tied to its `server_tool_use` call through `tool_use_id`, and an inner `content` object with a `type` of its own.

```python
def describe(block) -> str:
    inner = block.content
    if inner.type == "bash_code_execution_result":
        return f"exit {inner.return_code}, {len(inner.content)} file(s)"
    if inner.type == "text_editor_code_execution_view_result":
        return f"read {inner.num_lines} of {inner.total_lines} lines"
    if inner.type == "text_editor_code_execution_create_result":
        return "existing file" if inner.is_file_update else "new file"
    if inner.type == "text_editor_code_execution_str_replace_result":
        return "\n".join(inner.lines)
    return inner.type
```

**Case 1, shell command.** Use an outer `bash_code_execution_tool_result` for `ls -la | head -5`. Its inner object supplies `stdout`, `stderr`, `return_code` of 0 and `content` equal to `[]`. Expect "exit 0, 0 file(s)".

**Case 2, `view`.** The call's input names a `path`. The result offers `file_type`, `content`, `num_lines`, `start_line` and `total_lines`. Here `content` is the file's text, unlike the list in case 1.

**Case 3, `create`.** The input has `path` and `file_text`. Run the case with `is_file_update` false, then true, since the flag reports whether the file was already there.

**Case 4, `str_replace`.** The input has `path`, `old_str` and `new_str`. The fixture includes `old_start`, `old_lines`, `new_start` and `new_lines`, which position the edit, plus `lines`. Assert that the removed line opens with `-` and the added line with `+`.

**Case 5, shared outer type.** Cases 2 to 4 all arrive as `text_editor_code_execution_tool_result`. Confirm that `describe` yields three different outputs, proving that it branches on the inner type.